Collaborating on a broadcast campaign or an email template in Resend can involve an AI agent reading the content of the draft. The agent is able to connect to the visual editor found in the Resend dashboard and to disconnect from it. This editor feature belongs to the Resend connector, an MCP server in the Claude marketplace, which supplies the tools `connect-to-editor` and `disconnect-from-editor`.